Reading through a plugin before installing it for her team, a developer opens the file meant to run an entire crypto account setup and is surprised that it holds no code for fetching balances or calculating anything. She wonders where the real work happens.

The `tres-onboarding` skill of the TRES Finance plugin for Claude Code has no low-level logic of its own, by design. It describes itself as "a conductor that keeps the onboarding moving forward while each sub-skill handles the details." A sub-skill is one of the plugin's dedicated skills for a single task, such as `tres-wallets-upload`. For each of the 8 steps, the skill tells Claude to invoke the matching sub-skill by name, read that sub-skill's `SKILL.md`, and follow its instructions. Claude's own job is to move smoothly between steps and keep the user oriented.